`ANTHROPIC_API_KEY`, `sk-ant-` and `claude_code/routines` are the strings that expose API keys and Claude Code routine tokens at the start of a `limited` sandbox migration in Claude Managed Agents (beta). Run them against the files, repositories, agent prompts and deployments that your sessions use. Vault credentials need their own check, for API keys from any Claude organization. The step ends by connecting each key to the code that calls the Claude API with it from inside the sandbox.